**Q: If I give Claude a big skill with lots of files, does everything get loaded up front and eat my tokens?**

It doesn't. Claude skills use progressive disclosure, meaning their content loads in three stages to optimize token usage:

1. **Metadata.** The skill's name (up to 64 characters) and description (up to 1024 characters) are always visible.
2. **Instructions.** These load when the skill is relevant.
3. **Resources.** Scripts and files load as needed during execution.

So the part that is constantly present is only the name and description. A skill that isn't relevant stays at stage one, and a bundled script or template comes in only during execution, when it's needed. For the instructions stage, under 5,000 tokens is the recommended size.